The Constant Contact app for Claude supports revising a draft email in rounds. When the previewed email is not quite right, its Claude marketplace listing says, the user gives feedback in chat, makes edits and previews again. This cycle repeats until the email is exactly what the user wants.